Joining or starting a Zoom meeting or webinar from Unreal comes third in the Meeting SDK sequence, and it uses credentials that suit the participant's role. Two things precede it: first the SDK is initialized and event handlers are registered, and then the SDK session/token is authenticated. Afterward, the app handles in-meeting events along with updates to network and media state. That sequence is the lifecycle order given by the Zoom plugin's Meeting SDK Unreal 5-Minute Preflight Runbook in Anthropic's knowledge-work-plugins repository.